The thinking feature of the Claude API does not make every answer better. Its value depends on whether the answer rests on a sequence of steps, which is the case in math, coding, analysis, and agent work. At the other end are lookups and short labels. Those gain little from reasoning before the reply, and Claude thinks little about them.